Claude Slides can build a deck from several kinds of starting material. From a document or notes, it can turn an attached strategy memo into a 10-slide deck for a leadership review. From numbers in a connected tool, it can pull Q3 revenue, new customers and churn from a CRM for a quarterly review. From a deck you already have, it can treat last quarter's board update as the pattern and rebuild it with new figures from a spreadsheet.